"List everything you can do with invoices," a user tells a bookkeeping assistant. The product has 18 invoice tools hidden in a catalog that Claude looks through on demand, yet the logs show only five coming back. The developer suspects that the other 13 are misconfigured.

Nothing has to be broken for this to happen. On the Claude API, each search by the tool search tool returns up to 5 matching tools by default. A different cap comes from `limit`, a field that Claude can set in its search input to any integer from 1 to 10,000. A regex search input with room for all 18 tools looks like this:

```json
{"pattern": "invoice", "limit": 20}
```

`limit` is part of the search that Claude writes. A higher value can load more definitions into the context window, and those definitions count as input tokens.